**Q: Go SDK, Claude tool use: how do I get typed arguments out of a `ToolUseBlock`, and which ID goes on my result?**

Decode the raw JSON input into your own struct, and put the tool use block's ID on the result. In the Anthropic Go SDK, `variant.JSON.Input.Raw()` returns the input of an `anthropic.ToolUseBlock`, ready for `json.Unmarshal`. Build the reply with `anthropic.NewToolResultBlock(block.ID, string(b), false)`.

```go
switch variant := block.AsAny().(type) {
case anthropic.ToolUseBlock:
	var input struct {
		Location string `json:"location"`
	}
	err := json.Unmarshal([]byte(variant.JSON.Input.Raw()), &input)
	if err != nil {
		panic(err)
	}

	b, err := json.Marshal(GetCoordinates(input.Location))
	if err != nil {
		panic(err)
	}
	toolResults = append(toolResults, anthropic.NewToolResultBlock(block.ID, string(b), false))
}
```

Here `block` is an element of `message.Content`, `GetCoordinates` is your function, and `toolResults` is a `[]anthropic.ContentBlockParamUnion`.